**Q: Every time I open a new chat, I have to re-explain my project, my preferences, the decisions we already made last week... Would Vertiso Memory actually help with that?**

That is the problem its maker says it addresses. According to the Vertiso Memory listing in the Claude marketplace, you connect it once, and after that your assistant can capture and recall four kinds of information: durable facts, decisions, preferences and project context. The listing says this works across every tool you use, so the assistant does not have to start from scratch in each new conversation. In your case, the decisions from last week and the background of the project are the sort of thing it is meant to hold.